**Replacing a guessed sleep time**

A podcast tool writes show notes by calling the Claude API over plain HTTP. Whenever it gets a 429 `rate_limit_error`, the script sleeps for a fixed minute, a number the developer picked by guesswork.

The response itself can supply the number. On a Claude API 429, the `retry-after` header gives the number of seconds to wait before retrying. The script reads that header and sleeps for the stated time:

```python
import time

# headers holds the HTTP headers of the 429 response
wait = headers.get("retry-after")
if wait is not None:
    time.sleep(float(wait))
    # then send the request again
```

The check for a missing value matters. A 429 caused by the usage tier's monthly spend cap has no `retry-after` header, and retries fail until access resumes, so the script should stop and report that case.